A support operations analyst, Ingrid, keeps seeing the same complaint: customers who leave the Android app in the middle of a help session cannot get back into it. New sessions start without trouble. She wants to file a ticket that sends engineers to the right area. The Zoom plugin's Contact Center Android runbook, in Anthropic's knowledge-work-plugins repository, has a fast decision tree that links symptoms in a Zoom Contact Center integration to likely causes.

For a rejoin or resume that fails, the tree points to a mismatch in lifecycle callbacks or in the deep-link/scheme configuration. Ingrid's ticket therefore asks for a review of those two areas. The tree assigns different suspects to other symptoms; an invalid `entryId` or `apiKey`, for example, is listed for a UI that does not open.